Lena makes soy candles and has decided her Etsy buyers should not pay for postage separately. She needs a new price that absorbs the shipping cost, and she worries the numbers will look different when someone orders three candles at once instead of one.

Both parts of her problem belong to `free-shipping-price`, a skill in the Product Pricing for Etsy plugin listed in the Claude marketplace. It works out the Etsy price when shipping is included in it. It also shows what free shipping does to profit in two cases: for one item, and for several items in one order. That lets Lena compare the single-candle sale with the three-candle sale before she changes her listings.

The skill is meant for when a seller wants to offer free shipping, which is the situation Lena would describe to Claude after adding the plugin.